**Q: Users keep telling us the app feels slow, and we lean heavily on an ORM. Which subagent would the claude-code-setup plugin point us to?**

The performance-analyzer. The plugin's claude-automation-recommender skill offers this subagent template (a specialized Claude instance that runs in parallel) for finding performance bottlenecks, and both things you describe are among its signals. The full list is database queries, seen in ORM usage or raw SQL; high-traffic code, such as API endpoints and hot paths; performance complaints, meaning user reports of slowness; and complex algorithms with nested loops or recursion.

According to the template, the agent is there to find N+1 queries, O(n²) algorithms and memory leaks. It runs on sonnet and has Read, Grep, Glob and Bash.